**`messages=[user_message, system_message]`: the Python layout for an inline tool**

`messages` carries the new tool in this beta pattern for the Anthropic Python SDK: a user message first, then a system message whose `content` holds a `tool_addition` block with a `tool_definition`. The call goes through `client.beta.messages.create` with the `inline-tools-2026-09-15` beta, and `tools` retains at least one non-deferred tool. When `claude-opus-5-6` calls the new tool, a standard `tool_use` block appears in `response.content`.

```python
client = anthropic.Anthropic()

user_message = {"role": "user", "content": "How many orders shipped yesterday?"}
system_message = {
    "role": "system",
    "content": [
        {
            "type": "tool_addition",
            "tool": {
                "type": "tool_definition",
                "definition": {
                    "name": "db_query",
                    "description": "Run a read-only SQL query against the analytics database.",
                    "input_schema": {
                        "type": "object",
                        "properties": {"sql": {"type": "string"}},
                        "required": ["sql"],
                    },
                },
            },
        },
    ],
}

response = client.beta.messages.create(
    model="claude-opus-5-6",
    max_tokens=1024,
    betas=["inline-tools-2026-09-15"],
    tools=[
        {
            "name": "get_weather",
            "description": "Get the current weather for a location.",
            "input_schema": {
                "type": "object",
                "properties": {"location": {"type": "string"}},
                "required": ["location"],
            },
        },
    ],
    messages=[user_message, system_message],
)

for block in response.content:
    if block.type == "tool_use":
        print(block.name, block.input)
```